# Briefing: "Advancing Claude for Excel and PowerPoint"

**What was announced.** In the article "Advancing Claude for Excel and PowerPoint," Anthropic described three updates to its two add-ins, Claude for Excel and Claude for PowerPoint:

1. Shared conversation context across open Excel and PowerPoint files.
2. Skills, meaning saved workflows that run as one-click actions, inside both add-ins.
3. Availability through three cloud platforms: Amazon Bedrock, Google Cloud's Vertex AI, and Microsoft Foundry.

**The lead change.** From the day of the announcement, the two add-ins began sharing the full context of a user's conversation across all open files. Every action Claude takes in one application is informed by what is happening in the other, so work on a slide draws on what has gone on in the workbook, and the reverse.

**Anthropic's stated purpose.** The company said the updates let Claude move between tasks, spreadsheets, and slides, so that users can work with a higher degree of efficiency and quality without having to re-explain at every step.

**Who could use it at announcement.** The improved communication between Claude for Excel and Claude for PowerPoint was offered in beta to all Mac and Windows users on paid plans. Skills in Excel and PowerPoint were also available on all paid plans.

**Later addition.** An update to the article dated April 10, 2026 reported that the Claude for Word beta was available on Team and Enterprise plans. That note names two specific plans, whereas the Excel and PowerPoint features were described as reaching all paid plans.